Labeled details such as an amount or a category can appear in columns in a Zoom Team Chat chatbot message. Each pair is a `{ "key": ..., "value": ... }` object in an `items` array, and the component holding that array is `fields`. A horizontal line that separates those details from what follows comes from `divider`. The `body` array below uses both, in the form given by the Message Card Components Reference of the partner-built Zoom plugin in Anthropic's knowledge-work-plugins repository.

```javascript
"body": [
  {
    "type": "fields",
    "items": [
      { "key": "Amount", "value": "$500.00" },
      { "key": "Category", "value": "Travel" }
    ]
  },
  { "type": "divider" }
]
```